**How to connect identity in a new Claude for Government tenant**

Three consecutive steps of the Claude for Government tenant setup wizard deal with identity: Domains, Single sign-on and Provisioning. Work through them as a tenant administrator.

1. **Confirm a verified domain.** Claude for Government assigns a person to a tenant by looking at the domain of their email address. Nobody else can sign in until at least one verified domain is registered. When Anthropic has already verified the domain you intend to use, go directly to the next step. To add another domain, use the Domains page, and read the warning there first so that you can still sign in.

2. **Connect single sign-on and test it.** With single sign-on connected, people begin at a Claude app or the web portal, and Claude for Government passes them to your identity provider. Use **Test sign-in** on the Single sign-on step to confirm that the connection works.

3. **Connect SCIM if your provider supports it.** SCIM lets your identity provider push accounts and groups, so accounts are created automatically. The Provisioning step is optional, but highly recommended. The SCIM base URL appears on this step under the label **Tenant URL**. You may advance through the wizard while the setup on the provider's side is still unfinished.

4. **Add group-based placement afterward.** Provisioning rules place people according to group membership. They become possible once your provider has pushed at least one group, and you add them on the Identity and access page.